For most cases, 360P is the video quality that the Zoom plugin's video-sdk/web skill recommends in browser apps built on the Zoom Video SDK for Web. That level has the value 2 and sits in the middle of five: 90P (0) and 180P (1) fall below it, while 720P (3) and 1080P (4) are above it. Code names these levels `Video_90P`, `Video_180P`, `Video_360P`, `Video_720P` and `Video_1080P`, all members of the `VideoQuality` enum from `@zoom/videosdk`. In the example, `stream` is the session's media stream and `userId` identifies a participant.

```javascript
import { VideoQuality } from '@zoom/videosdk';

const videoElement = await stream.attachVideo(userId, VideoQuality.Video_360P);
```